A repeat upgrade of self-hosted Claude Managed Agents on Docker Compose, following a rollback to 0.16.x or earlier, returns files to a session's `/workspace`. They come back as they were before the rollback. This holds for sessions that were not archived, deleted, or lost in a database restore. For sessions in those three groups, the upgrade deletes the volumes instead.